A Java developer is building a regression tester for a point-of-sale desktop app. Claude clicks through the app and also runs shell commands and edits files. She is unsure how many beta opt-ins those three tools need and where the SDK takes them.

With an earlier version of the computer use tool, the beta `computer_20251124` or `computer_20250124`, only the computer use tool needs a beta header. The bash and text editor tools in the same request need none.

The header value is `computer-use-2025-11-24` for `computer_20251124` and `computer-use-2025-01-24` for `computer_20250124`. The Claude SDKs accept it through `betas`, with these language-specific spellings:

- C# and Go: `Betas`
- Java: `.addBeta()`
- Rust: `.add_beta()`

The call must also go through the SDK's beta namespace. For her Java tester on `computer_20251124`, she passes `computer-use-2025-11-24` to `.addBeta()` and uses the beta namespace on every request.